Two colleagues at a library-catalog software shop disagree. One insists that a 16,384-token limit on each agent turn always wrecks results, and the other has seen no failures from it on their Claude Fable 5.1 agent. Both views match something that Anthropic measured about the output cap, the per-turn token limit on the Claude API.

On a 100-problem subset of SWE-bench Pro, run on August 26, 2026, Claude Fable 5.1 at its default effort solved 94 of 100 problems at a 16,384-token cap and 94 at a 64,000-token cap. That was one run per cap, and the subset's scores are not comparable to those of the 482-problem set it was drawn from. On a separate internal set of repository tasks, the same low cap ended 117 Claude Fable 5.1 attempts, and only 9 still passed. The effect depends on the workload, so the shop should run its own tasks at both caps.